**Clipboard tools used by Claude Code fullscreen rendering**

`pbcopy`, `wl-copy`, `xclip`, `xsel`, and `Set-Clipboard` are the native tools Claude Code runs on a local session to copy a mouse selection in fullscreen rendering (a research preview):

* **macOS**: `pbcopy`
* **Linux**: `wl-copy` on Wayland, or `xclip` or `xsel` on X11, whichever is installed. Both the clipboard and the PRIMARY selection are written, so middle-click paste works.
* **Windows and WSL**: PowerShell `Set-Clipboard`

Inside tmux, Claude Code also writes to the tmux paste buffer, and over SSH it falls back to OSC 52 escape sequences. A toast after each copy names the path used.